`send_slack_message`, the example Agent SDK tool written in Python for Anthropic's agent-sdk-workshop, is a mock. It sends nothing to Slack. The function only returns text that starts with `[MOCK] Would have posted to #`, followed by the channel name and the message, using the workshop's `_text_result` helper. A production version would call the Slack API at this point in the function body.

```python
# For the workshop: mock it. In production: call the Slack API here.
return _text_result(
    f"[MOCK] Would have posted to #{channel}:\n{message}"
)
```